**A Claude Code subagent that follows the main conversation instead of its own setting**

Suppose a custom subagent is written to prompt for permission, yet it accepts file edits automatically. The likely cause is the main Claude Code conversation: when it is in `acceptEdits`, auto mode or `bypassPermissions`, the subagent adopts that mode and its own `permissionMode` value has no effect. The reverse surprise also happens. A subagent may request permission while the main conversation is in `bypassPermissions`; in that case, check whether the tool call belongs to the actions that no permission mode auto-approves.